The Recon Agent, the autonomous cyber investigator that Outtake built on Claude, can read, write, and run code. Anthropic's article of July 22, 2026 says these abilities let it carry out its workflow of investigating the network behind an impersonation. The agent can also interact directly with malicious login pages, and it does so to see where stolen credentials actually go.